**Q: Our backend only sends messages, so we gave it `AnthropicInferenceAccess` on Claude Platform on AWS. It can't see anything in our memory stores, can it?**

It can. The `AnthropicInferenceAccess` managed policy contains a `Get*` wildcard, and that wildcard includes the AWS IAM action `aws-external-anthropic:GetMemoryStore`. With this action a principal reads a memory store's metadata, all of the memories inside it and its memory version history. Two other managed policies on Claude Platform on AWS, `AnthropicReadOnlyAccess` and `AnthropicLimitedAccess`, include `GetMemoryStore` through their own `Get*` wildcards. A principal holding any of the three policies can therefore read the memories themselves as well as the store's metadata.